**Showing a code snippet before Claude Sonnet 5.5 finishes its turn**

Midway through a long task, Claude Sonnet 5.5 may need the user to see a precise snippet, or to answer a question. A summarized progress note in a `thinking` block is the wrong vehicle, because the user reads a summary there and not the original wording. Give the model a tool that sends the user a message, and tell it to call that tool for this kind of content alone. Since the `tools` list should stay the same throughout the session, include the user-messaging tool from the very first request.